Each shop manager in a bakery chain has had a session going with the flour-and-packaging ordering agent since last month. Head office has now set the agent to `{"type": "always_ask"}`, the permission policy that makes every tool call wait for approval. New sessions wait as intended, while the managers' old ones carry on as before.

Claude Managed Agents on Amazon Bedrock (beta) doesn't apply an agent update to sessions that already exist. The last step in requiring approval is therefore to archive each existing session of the agent and start a new one in its place. The same applies to sessions of any coordinator, an agent that lists other agents, if it lists this one.

The earlier steps come first. The coordinator must already name the agent's new version, and the update also misses new sessions that name an older version or override the agent's tools.